**Questions and answers: memory and initiative in Claude Tag**

*What happens when someone mentions @Claude in Slack?*
With Claude Tag (beta), Claude reads the thread, uses the connected tools, does the work, and reports back, much as a teammate would.

*Does it forget between threads?*
It remembers what happens in each channel, so long-running work needs no re-explaining. Insight Health, maker of the MagicDocs referral coordinator, had used it for three months in engineering and support channels free of protected health information when Anthropic wrote about it on September 14, 2026. There it carried context from thread to thread while investigating production alerts, filing and de-duplicating tickets, and reviewing PRs.

*What did that memory do during incidents?*
It let Claude Tag spot that a new complaint matched a known issue with a fix pending, recall investigations from weeks earlier, and follow standing instructions unprompted. Working with Insight Health's second agent, Zeus, it investigated alerts, posted progress in the thread, opened a draft PR, and monitored tests. An engineer then reviewed and merged.

*Can it act without being asked?*
Yes, when allowed to watch a channel and step in. At Tennr, a patient orchestration platform, a bug in the internal offer portal briefly showed candidates variable comp incorrectly, and Claude posted a channel-wide notice unasked.

*What else did it do at Tennr?*
Roughly a month produced 15+ shipped tickets, among them target bonus fields, self-service admin controls, a benefits section built from an uploaded PDF, and a "Sign your offer here" banner linking to Dropbox Sign. It secured a publicly exposed copy API the same day it was flagged and fixed an Ashby import bug that was resetting equity on live offers.

*Was it limited to engineering?*
No. Insight Health also used it for hiring, vendor negotiation prep, general business operations, and contract reviews that checked terms against call transcripts.